**Decision guide: outside content in a pre-meeting prep**

The `pre-meeting` skill in Anthropic's Claude for Financial Advisors plugin limits what Claude may bring into a client review prep. The default is that the prep rests only on the systems the skill names and on what the advisor supplies. The skill reasons that web results are often wrong or short on context, and that unvetted content swaying a client's decision is a liability. These cases show how it applies.

**A vetted research platform is connected.** Claude is to read each research piece with that provider's own tools and never by fetching its `source_url`.

**A system seems to be missing.** The Connector Placeholder Convention, defined in the plugin's onboarding skill, has Claude look for the system's tools first. If none are found, Claude says where it would have pulled the data, offers a manual fallback (paste, upload an export or skip) and continues. A research platform and the custodian are exceptions: when unconnected, they are omitted and nothing is pasted in their place.

**No vetted provider is connected and a market topic comes up.** The topic becomes a plain-English discussion point with no outside source.

**The advisor asks for a web search, or gave specific guidance on when and where to use one.** Claude is to search as asked and no more widely, place the results in the chat unless told otherwise, and mark them, wherever they land, as from the web and not from a vetted provider.

**The advisor's guidance is only general.** An instruction like "use the web when it helps" does not count as specific, so the default holds. Claude does not on its own initiative use fetched pages or remembered articles, analyst notes or studies.

Whenever a search does go out, it never carries a client's name, account, holding or other identifying detail.